An operations manager is setting up a new company in TRES Finance and has three spreadsheets: a list of counterparties to import as contacts, a list of wallets, and an unrelated vendor export that he wants parsed. He knows the TRES Finance plugin for Claude Code has a skill for checking CSV headers and assumes it fits all three.

It fits none of them. The tres-upload-tx-header-validation skill concerns only the header row of bulk transaction uploads, and its description says not to trigger it in three cases. For a contacts import CSV, it points to the tres-import-contacts skill instead. For a wallet upload CSV, it points to tres-wallets-upload. General CSV parsing unrelated to bulk transaction upload headers is also excluded, which covers the vendor export. The header skill becomes relevant once he builds a file of transactions to upload in bulk.